Claude in Chrome, the extension that lets Claude read, click, and navigate websites, is available on paid Claude plans: Pro, Max, Ultra, Team, and Enterprise. Subscribers can use it in the Chrome side panel, in Claude Cowork, and in Claude Code. For model selection, Claude in Chrome is available on all public Claude models. Enterprise plans add one condition: the side panel uses the classic experience until an owner enables Claude in Chrome and Cowork in the cloud.